**`ANTHROPIC_PROFILE`**

`ANTHROPIC_PROFILE` is the environment variable that names the Anthropic profile, a credential configuration file, for Claude Code to use. A profile selected this way ranks above a claude.ai login regardless of its auth mode, so `oidc_federation` and `user_oauth` profiles are treated alike. It is the first of the three profile and federation sources that Claude Code checks. An API key for the Claude Console that `/login` saved still takes priority, and the variable isn't read in bare mode, Claude Desktop or cloud sessions.